**Questions and answers: the React Native wrapper for the Zoom Meeting SDK on Android**

These answers reflect the Android setup notes in the Zoom plugin, a partner-built Claude plugin kept in the anthropics/knowledge-work-plugins repository on GitHub. The notes sit in the plugin's React Native Meeting SDK skill, in the file `skills/meeting-sdk/react-native/references/android-setup.md`.

*Which Android library does the plugin show for the Meeting SDK?*

It shows one Gradle dependency line, which it calls representative and which it draws from the SDK package example:

```gradle
implementation('us.zoom.meetingsdk:zoomsdk:6.7.2')
```

*Can that line be copied into any project unchanged?*

The plugin advises against assuming so. It tells developers always to verify against their app's own React Native/Gradle/Kotlin compatibility matrix, which is the combination of those three tools' versions that the app can run with.

*Does the wrapper carry meeting options through?*

The wrapper is the React Native layer over the Zoom Meeting SDK. The plugin reports that it maps many flags of `JoinMeetingOptions` and `StartMeetingOptions`. The word used is "many", so the plugin does not claim that every flag is mapped.

*When does the `language` setting get used?*

The plugin observes that the native bridge, the code that links React Native to the Android side, consumes the `language` setting during `updateMeetingSetting`.

*How firm are these statements?*

Apart from the dependency, the plugin lists them as observed setup details, and its advice to verify against the app's compatibility matrix closes the whole list.